# Design note: when Claude Code asks before loading an import

Memory files are the instruction files that Claude Code loads into context, and they can pull in other files with `@path` imports. Whether Claude Code asks permission first depends on the scope of the file that holds the import.

**Project-level files.** These may contain content that other people committed to a shared project. An import in one of them is *external* when its path resolves outside the working directory. On the first interactive terminal session you start in a project with external imports, Claude Code displays an approval dialog naming the files. The purpose is to protect you from what others commit. Choose with care: after a decline, the imports remain disabled and you aren't shown the dialog again.

**User-scope files.** `~/.claude/CLAUDE.md` and `~/.claude/rules/` are files you wrote yourself. Claude Code loads their imports with no dialog and trusts them like the rest of your personal configuration. Cowork sessions on your desktop are the exception to this.

**A legitimate external import.** Private preferences for one project normally go in `CLAUDE.local.md` at the project root, listed in `.gitignore` so the file stays out of commits. That arrangement has a limit with git worktrees: an ignored `CLAUDE.local.md` is present only in the worktree where it was created. Sharing personal instructions across worktrees means importing a file from the home directory:

```text
# Individual Preferences
- @~/.claude/my-project-instructions.md
```

This path resolves outside the working directory, so in a project-level memory file it is an external import and appears in the approval dialog.